**Environment variable credential: supported when you host the server**

An environment variable credential lets an agent's commands call a service while the sandbox holds only a placeholder for the secret. A self-hosted Claude Managed Agents server accepts this kind of credential, but only with its egress gateway, `cma-egress`, turned on. You create one as the "Add a credential" guide shows, and the server then checks extra rules of its own. The hosted guides call these credentials unsupported with self-hosted sandboxes; that statement is about the hosted service.